The Create workspace page in the Claude Console, at `platform.claude.com/settings/workspaces/new`, holds the **Workspace geo** field, which governs where data is stored at rest and where endpoint processing occurs. To open it, go to `platform.claude.com/settings/workspaces` and click **Create workspace**. On the page, enter a name, confirm the value shown for workspace geo and click **Create workspace**. The value can't be changed afterward. On Claude Models on Google Cloud (Anthropic managed), this field doesn't appear.